The Programs page of the Claude Console (platform.claude.com/settings/programs) is where an Organization Admin accepts the terms for Enterprise Frontier Safeguards, in beta on Claude Platform. Click **Accept terms** on the **Enterprise Frontier Safeguards** card. If the button isn't there, sign in to the Verification Portal at portal.anthropic.com, select your organization, and click **Accept terms**. When the organization has access, the Programs page shows a **Configure** button for it.